**File path clicks in Ghostty, Warp, and VS Code**

Ghostty and Warp on macOS let a `Cmd`-click on a file path open the file beside the conversation in Claude Code's fullscreen rendering (research preview), when Claude Code can show it there. The VS Code integrated terminal and similar xterm.js-based terminals differ: Claude Code defers to the terminal's own link handler there, which uses the same gesture of holding `Cmd` on macOS or `Ctrl` on Linux and Windows while clicking.